Late on a Friday, Greta, a systems administrator at a publishing house on Claude Enterprise, needs one obsolete Plugin gone and would rather stay in her terminal than write a program.

A single curl command against the Plugins API's Delete Plugin endpoint handles it:

```bash
curl https://api.anthropic.com/v1/organizations/plugins/$PLUGIN_ID \
    -X DELETE \
    -H 'anthropic-version: 2026-10-21' \
    -H "Authorization: Bearer $ANTHROPIC_API_KEY"
```

She sets `PLUGIN_ID` to the Plugin's ID, which begins with `plugin_`, and `ANTHROPIC_API_KEY` to an Admin API key with the `write:plugins` scope. The `-X DELETE` flag selects the method, and the `anthropic-version` header is needed because the command sends no `anthropic-beta: ce-plugins-2026-09-01` header.

The command permanently deletes the Plugin with all its versions. It works only for a Plugin in a `manual` marketplace; one synchronized from a repository returns a 400.